Refusing requests to the Compliance API in Claude for Government takes one switch, and using it does not remove existing keys from the list, so an administrator can still revoke them. An organization owner can see the switch but cannot alter it, because changing it is reserved for tenant administrators. On the admin portal's **Config** page it is labeled **Compliance API**, and its default state is on.